**Advice column: "My Java names were translated from a teammate's script"**

*A teammate has Claude Managed Agents working in another language's SDK. I converted the field names to camelCase builders in Java by analogy. Is that safe?*

It is not. Another language's SDK, like a cURL payload, tells you little that is dependable about the classes, methods, namespaces, fields or behavior of the Anthropic Java SDK. Start from names known to exist in Java, and confirm anything else in the Java SDK repository or on the relevant docs page.

Begin with the library itself. The Managed Agents bindings (beta, under `client.beta()`) ship in this Maven artifact:

```xml
<dependency>
    <groupId>com.anthropic</groupId>
    <artifactId>anthropic-java</artifactId>
    <version>3.24.0</version>
</dependency>
```

Environment configuration shows why translation by analogy is risky. Every level has its own named class in `com.anthropic.models.beta.environments`:

```java
EnvironmentCreateParams.builder()
    .name("my-dev-env")
    .config(BetaCloudConfigParams.builder()
        .networking(BetaLimitedNetworkParams.builder()
            .allowPackageManagers(true)
            .allowMcpServers(true)
            .build())
        .build())
    .build();
```

Notice that the outer class has no `Beta` prefix while the two inner ones do. The config slot takes a `BetaCloudConfigParams`, and its networking slot takes a `BetaLimitedNetworkParams`.

Sessions have a similar Java-specific detail. When the session builder needs to know which agent to run, you can hand it the plain ID with `.agent(agent.id())`, or you can construct the typed object with `BetaManagedAgentsAgentParams.builder()...build()`, where the dots stand for builder calls that you should look up in the repository. Both forms are accepted.